Spotted a wrong redirect URI path after sending your app to Anthropic? For a Linked billing app in the Claude Platform OAuth beta, fix it on the **Settings** tab and save; Anthropic then reviews the corrected app instead. Expect no prompt to confirm and no status change, and note that a logo is stored the moment you upload or remove it. This behavior covers three statuses, even for a live app with a pending change: **In review**, **Testing**, and **Not approved**.